A colleague who receives a shared Claude Science chat can do more than read it: they can explore a protein structure, a table, or a figure directly. This depends on being in the sender's Team or Enterprise organization, using a computer, and having **Artifacts** turned on under **Organization settings > Artifacts**. Adding the **Claude Science** plugin isn't required of the colleague if the organization makes it available. The feature that displays these results is the set of interactive viewers.